Before every client call, an account rep repeats the same research steps by hand, and her manager wants to know what progress with AI would look like for her. Anthropic's guide "Deploying Claude across your organization" uses almost this case to explain its Claude Cowork adoption levels. When a rep takes the call-prep workflow she has been running manually and turns it into a `/call-prep` skill, she crosses from Level 1 to Level 2, and the skill becomes an asset the rest of the organization can inherit. When she schedules that skill to run before every calendar event tagged "external," she is at Level 3. The guide expects champions, its early adopters, to reach these levels during the Pilot phase in Months 2-3.